`client.Beta.Files.List()` lists files through the beta Files service of the Anthropic Go SDK. Version 1.68.0 (2026-08-27) changed how it paginates, including the page type it returns and the fields on its parameters, `BetaFileListParams`. In that release `ListAutoPaging()` began returning `pagination.PageCursorAutoPager[BetaFileMetadata]`.

```
before 1.68.0: pagination.Page[BetaFileMetadata]
               fields Data, HasMore, FirstID, LastID
               params BeforeID / AfterID
1.68.0:        pagination.PageCursor[BetaFileMetadata]
               fields Data, NextPage
               params Page / IDs
```